Claude Cowork can produce recurring reports: the user schedules a report once and receives it daily, weekly or monthly. Claude pulls the numbers, compares them with the period before and builds the deck. On the Cowork product page, Anthropic illustrates this with a prompt that begins "Every Monday morning, build last week's marketing readout." That prompt takes web views and signups from Amplitude and the newsletter, social and webinar numbers from Marketing/Channel-tracker in Drive.